Mei inherited a classroom reading log from a colleague. It renders in Claude as an MCP App, and its dependencies haven't been touched since the colleague left. She now wants Claude to add book titles to the log on screen, and she wonders whether anything needs updating first.

The dependency to check is the MCP Apps SDK. Her plan calls for an app tool, a tool that lets Claude change what an MCP App shows while a user has it open. The function that registers one with a schema library is `app.registerTool`, and it requires `@modelcontextprotocol/ext-apps` 1.7.0 or later. If her installed version is older, she upgrades the package before calling the function.

She also needs a library that implements Standard Schema with JSON Schema output, such as zod 4.2 or later. App tools aren't available in every organization or conversation, even on the right version.